Verified organizations have access to a Claude model family whose three current versions each offer 1M tokens of context and a 128K-token output maximum. That family is Claude Mythos. When such an organization needs the model ID for the Claude API, it uses the alias: Claude Mythos 5 goes by `claude-mythos-5`, Claude Mythos 5.1 by `claude-mythos-5-1`, and Claude Mythos 5.2 by `claude-mythos-5-2`.